**A reviewer on my pull request claims that defining an agent is "just config," so `/v1/agents` has a different data-handling status from running sessions. True?**

Your reviewer is mistaken. One data-handling status for Claude Managed Agents (beta) spans three endpoints:

- `/v1/agents`
- `/v1/sessions`
- `/v1/environments`

None of the three is eligible for HIPAA. None is eligible for zero data retention (ZDR) either, unless the deployment is self-hosted Managed Agents under Legacy ZDR, which is the sole ZDR exception. So the agent definition endpoint and the environment endpoint are treated exactly like the session endpoint, regardless of how configuration-like their contents look.